A recipe-publishing site stores what its Claude agent produces on the server's disk. The first draft of the Go code builds each path from the name that came with the file, so the application does not control what ends up in its own paths.

In Claude Managed Agents, a session file's `Filename` was chosen by the agent or by whoever uploaded it. For that reason, save downloads under the file ID, `f.ID`. With the Anthropic Go SDK, make one directory per session:

```go
outDir := filepath.Join("session_files", session.ID)
if err := os.MkdirAll(outDir, 0o755); err != nil {
    panic(err)
}

// f is a listed session file, data is its downloaded content
if err := os.WriteFile(filepath.Join(outDir, f.ID), data, 0o644); err != nil {
    panic(err)
}
fmt.Printf("%s %q\n", f.ID, f.Filename)
```

The last line still prints `f.Filename` beside the ID, so editors can tell which saved file is which.